**A colleague says spotting `has_more` in the JSON tells you to send `after_id` next. Is that rule reliable?**

It isn't. The Claude API has two cursor schemes, and the `has_more` boolean can appear in both. Message Batches, Models and several Admin API endpoints take `after_id`/`before_id` and return `has_more` with `first_id` and `last_id`. Most Claude Managed Agents (beta) list endpoints take `page` and return `next_page`, and some endpoints on this `page` scheme also include `has_more` alongside `next_page`.

Following your colleague's rule, you could send `after_id` to an endpoint that expects `page`. Settle the question per endpoint instead: each endpoint's reference page gives its exact pagination fields.